# Beta features in the Message Batches API

The Message Batches API, which processes Claude Messages requests asynchronously, accepts most beta features in batched requests. Resumable Messages is one of them: this beta feature continues a long response in a later request. Not every beta option is allowed, however. The `server_timeout_minutes` parameter, which belongs to the Server timeout beta, produces a validation error in a batch, because a batch request uses the default server timeout.